A public library's interlibrary-loan assistant has one catch block around its HTTP requests, yet some agent failures never reach it. The developer wants to know where else to look.

The assistant runs on Claude Managed Agents (beta, header `managed-agents-2026-04-01`) in sessions with async tools, the option set by the `async_tools` field when a session is created. Errors in such sessions arise at three stages:

1. **Creating the session.** These errors have the status 400.
2. **Sending a message.** The API can reject a `user.message` event, with a 400 or, for some credentials, a 403.
3. **While the session runs.** These errors appear as events on the session's stream, such as `session.error`.

The catch block covers rejected requests, which are the first two stages. For the third stage, the assistant also has to read the session's stream and handle the error events it finds there.